A company on Claude Platform can create a customer-linked Enterprise Frontier Safeguards workspace in two ways, through the Admin API or through the Claude Console. In one case, someone who began with the API has to switch and follow **Create workspace** on the Console's Workspaces page. The signal to make that switch is a create-workspace request that returns `baa_confirmation_required`.